It is late, and a warehouse inventory agent was supposed to produce a restocking report. The on-call developer wants to check from a terminal whether the file exists, without writing a throwaway script.

For Claude Managed Agents (beta), the `ant` CLI lists a session's files in one command:

```
ant beta:files list --scope-id <session_id> --beta managed-agents-2026-04-01
```

`--scope-id` filters the Files API list to one session. Give it the session ID exactly as it was returned at creation, such as `sesn_011CZx...`, because the API validates the prefix. `--beta managed-agents-2026-04-01` supplies the beta header that session filtering requires, so keep both flags.

If the agent wrote the report to `/mnt/session/outputs/` in a cloud sandbox, the Files API captured it and the list includes it. The list also holds files that were mounted as inputs, such as the stock spreadsheet.